**I thought the Tines 3B connector for Claude only handled workflows. User and role management still has to happen somewhere else, doesn't it?**

That belief is mistaken. Administration is one of the Tines 3B connector's listed capabilities, and Claude can manage users, roles, and service accounts. Its tools include `create_role`, `delete_role`, `create_user_group`, `delete_user_group`, and `deactivate_user` for people and roles. The list also has `create_service_account`, `create_service_account_federation`, `delete_service_account_federation`, and `delete_oidc_provider`. Claude acts with the permissions of the 3B account you signed in with, and actions that change or delete data are flagged so that Claude asks you first.